**Is a proven domain only a launch requirement, or does it matter for later edits to a Sign in with Claude app too?**

It matters later as well. To send a change to a Sign in with Claude OAuth app (beta) for review, the app's homepage must be on a proven domain, meaning one whose control you showed with a DNS TXT record and that reads **Proven** in the Claude Console. There is one exception: a change that only removes the homepage or the logo doesn't need it. Be careful with the homepage case, because removing the homepage's hostname from a live app still limits sign-in to test users.